**Can Claude stream a tool's argument values at a finer grain?**

*I'm streaming tool calls through the Claude Messages API, and the arguments seem to show up in bursts with gaps between them. Is that just how it works?*

That is the default behavior: the API buffers each key and value of a tool call's `input` until it is complete, so events can pause while the model generates a value. Tool use also supports fine-grained streaming of parameter values. The switch is called `eager_input_streaming`, and you enable it on individual tools. Because the choice is made tool by tool, you can turn it on for the one tool whose parameter values you want streamed that way and leave your other tools on the default.